A procurement analyst at a retail chain is counting demand for a connector in her Claude Enterprise organization, and the numbers look odd. One colleague shows up twice, a former employee who she knows asked is absent, and a second connector ID gives her a `404`.

All three results are how the List Connector Request Requesters endpoint (`GET /v1/organizations/connector_requests/{directory_connector_id}/requesters`) of the beta Connectors API works. Entries are per request rather than per person, so someone who asked again after a decision appears once for each request. Only requests from current members are listed, which is why the departed employee is missing. When no current member of the organization has asked for a connector, the endpoint answers `404`.

To count people instead of requests, she should remove duplicate members from the entries herself. The Connectors API serves Claude Enterprise organizations only, excluding those with HIPAA readiness enabled.